**Worked example: an all-time presync export and a mode conflict**

Suppose a user runs tres-erp-rule-suggestions, the TRES Finance plugin skill for building ERP accounting rules, and accepts an all-time presync report. The skill has Claude omit the date arguments `timestamp_Gte` and `timestamp_Lte`:

```graphql
query {
  transaction(
    limit: 20
    offset: 0
    currency: "usd"
    exportName: "pre_sync_journal_<date_range>"
    exportFormat: "PRE_SYNC_JOURNAL"
    outputFormat: XLSX
    excludeSpam: true
    onlyReady: true
    applyFilterToChildren: true
    ignoreFee: false
  ) {
    __typename
  }
}
```

Claude then polls at 5-second intervals, up to 60 attempts:

```graphql
query {
  report(name_Icontains: "<exportName>", limit: 1, ordering: "-createdAt") {
    results { id status progress link }
  }
}
```

A `status` of `DONE` means the `link` URL can be downloaded with `curl` to `data/<org_name>/presync.xlsx`.

Next, suppose the cost basis mode is `by_wallet`, which tracks inventory per wallet, while the chart of accounts (CoA) has asset-named inventory accounts like "Digital Assets - Bitcoin". Such names point to by_asset mode, so structure and mode conflict. Claude offers three options. Changing the cost basis strategy to fit the existing CoA is the cleanest alignment and needs no CoA changes. Keeping the mode and creating matching accounts is standard but changes the CoA. Keeping the mode with non-standard conditions works but is misaligned.

Suppose the user keeps the mode and accounts are missing. In the gap analysis Claude lists them with recommended types and asks the user to create them manually in the ERP, such as NetSuite. After the user refreshes the chart of accounts in Tres, Claude re-fetches it via MCP:

```graphql
query {
  integrationAccount(isDeleted: false, limit: 500) {
    totalCount
    results { name value type }
  }
}
```